At the end of each quarter, Ben, an independent adviser, assembles a static report on how a client's existing holdings have done. He would like something the client can explore during their review call.

Claude's portfolio performance review workflow fits this need. It analyzes an existing portfolio to create performance reporting for quarterly reviews, and its output is an interactive dashboard suitable for internal review or client reporting.

The worked example in Claude Academy's financial analysis tutorial uses a concentrated technology portfolio, but the approach scales to any holdings where data is available. With the necessary integrations enabled, Ben follows three phases: he has Claude gather performance and fundamental data for all holdings, asks for analysis of the portfolio and its positions, and then requests the dashboard.